Three conditions must be met before a first investigation memo gets drafted. Every open issue needs one or more entries in the investigation log. The complainant and the respondent must each appear in log entries. The sources checklist has to be reviewed, and high-priority items still open on it have to be flagged. If any condition is unmet, Claude is instructed to give the attorney a warning and hold off on drafting. This check follows a read of the entire log, and it comes from the internal-investigation skill of the employment-legal plugin in Anthropic's claude-for-legal repository.